**Where the status line session cost comes from in Claude Desktop on 3P**

The session cost that Claude Desktop on third-party (3P) passes to a status line program in `cost.total_cost_usd` is the app's own sum, added up on the user's device. It covers sessions in the Claude tab and the Code tab, and Code sessions over SSH are included. A status line is one line of your organization's text above the message box, printed by a program you install and turned on with the `sessionStatusLine` key. When no status line is set, the built-in "Session cost (estimate)" line above the message box shows this same sum.